**Q: My understanding is that the bank-feed check in Anthropic's month-end-prep skill gets skipped for MYOB and Zoho Books. Correct?**

Correct. According to this skill in the small-business plugin, checking the bank feed first for unreconciled processor payouts applies to any ledger that carries a bank feed with a reconciled state. That is the usual case in Xero, and it also covers QuickBooks bank-feed lines when the connector exposes them. The other two lack the needed data: MYOB holds no bank side, and Zoho Books exposes balances but no bank-transaction list. A MYOB or Zoho Books close therefore goes straight to the CSV match.